**Showing agent text as it is written in Claude Managed Agents**

To display a reply before the model has finished it, a client can request stream-only `event_start` / `event_delta` events. They should be treated as a preview and nothing more, since delivery is best-effort and nothing in them is stored. The authoritative text arrives afterwards in the buffered `agent.message`. Previews are off unless requested, and the request is made by appending this to the Claude Managed Agents stream URL:

```
event_deltas[]=agent.message
```